Planning a tool that tests an online course platform by clicking through its lessons, an engineer needs to estimate the work. She is unsure which pieces come from Anthropic and which her team must provide.

With the browser and computer toolsets in the Anthropic Python and TypeScript SDKs (beta), the split is as follows. Her team brings the browser or desktop itself, along with a driver, the component that operates it. The driver can come from a provider, or the team can write one with a browser automation library such as Playwright.

On the other side, the SDK runs the configured checks, forwards passing calls to the driver, and builds each `tool_result`. The SDK's tool runner can also run the agentic loop of Claude's calls and their results. It is `client.beta.messages.tool_runner` in Python and `client.beta.messages.toolRunner` in TypeScript.